# Comparison: Git and publishing limits in Cowork and Code

Claude Desktop restricted several write operations in November 2026. The limits differ by surface, so the first step in diagnosing a refusal is to note whether the command ran in a Cowork task or a Code session.

| Operation | Where | Result | Release |
|---|---|---|---|
| Clone or fetch from GitHub | Cowork, restricted network | Works | v5.11492.0 |
| `git push`, Git LFS, SSH remotes | Cowork, restricted network | No longer works | v5.11492.0 |
| Package downloads, `npm audit` | Cowork | Works | v5.11492.0 |
| Registry publish or login | Cowork | Refused | v5.11492.0 |
| `git worktree add`, `move`, `remove` | Code, sandboxed shell | Fails | v5.11492.5 |

**Cowork and GitHub (2026-11-12).** Tasks with restricted network access were limited to clone and fetch. Nothing changed for deployments that use the organization's own model provider.

**Cowork and package registries (2026-11-12).** The registry rule covers three hosts: `registry.npmjs.org`, `registry.yarnpkg.com` and `crates.io`. Commands that Claude runs can still download from them and run `npm audit`. Publish, login and other requests are refused. Two groups were unaffected: tasks with the Domain allowlist set to "All domains", and third-party deployments.

**Code and worktrees (2026-11-13).** Besides the three failing worktree subcommands, a sandboxed commit fails if it targets a worktree that the session was not started in or given. A session that needs to commit in a particular worktree has to be started there or given it.